An Organization Admin resolves a missing approval for Enterprise Frontier Safeguards (beta). If your organization lacks Anthropic's approval to turn off Anthropic Human Review, a workspace save with your Amazon S3 bucket can fail with a Human Review error, and the admin should accept the terms. Where the terms aren't offered, ask your Anthropic account team. If approval is in place and your organization's policy doesn't require Anthropic Human Review, reload the page and save again, then contact the account team if the error comes back.